**How a lawyer works through a matter in GC AI**

GC AI is a Claude-powered platform for in-house legal teams. The steps below follow the typical flow described in Anthropic's case study on the company.

1. **Pick a surface.** Work can happen in the web interface or in tools that lawyers already use, through a Microsoft Word plug-in and Google Drive connectivity. A consistent intelligence layer carries the lawyer's company-specific context, playbooks, and prior work product across every surface.

2. **Bring in the input.** Lawyers typically start with a legal question, an issue, a contract, or a document.

3. **Let the system route it.** GC AI sends the input through governed workflows designed for common in-house tasks: contract review, regulatory research, and internal legal guidance. The platform is built on agentic infrastructure, but its focus is on reliable, operational outputs rather than open-ended model interaction.

4. **Draw on the knowledge management system for large matters.** Co-founder and CEO Cecilia Ziniti noted that many users handle dozens of documents exceeding 100,000 tokens each, quickly filling available context windows. GC AI's proprietary system supplies the relevant documents, sections, and metadata at the right time.

5. **Trace the findings.** The Exact Quote feature links conclusions directly to source text, so each finding can be followed to its origin. Integrated search surfaces primary and secondary legal materials and produces complete citations to specific statutes, regulations, and official guidance.

6. **Finish with human review.** The lawyer reviews the output, checks the reasoning, and confirms the relevant legal sources before finalizing advice or documents.